**Reading `stop_reason` when a server-side call has no result**

Server tools and the MCP connector show up in a Claude Messages API response as `server_tool_use` and `mcp_tool_use` blocks. Their calls can't be async. They can still appear in a conversation that uses async tools, the feature in which an application answers a slow custom tool call with a `tool_result` whose `status` is `"running"` and sends the outcome later as a late result. Async tools need no beta header of their own.

A response sometimes ends before one of these server-side calls has run. The test is a matter of identifiers. Each `server_tool_use` or `mcp_tool_use` block has an `id`, and the call is still without a result when none of the blocks after it in the same response repeats that value in `tool_use_id`.

Once such a block is found, the response's `stop_reason` falls into one of three cases.

With `pause_turn`, the application continues by putting the response in `messages` as the last entry. No `user` message follows it.

With `tool_use`, Claude has also called tools that the application runs. All of those `tool_use` blocks get their answers together in one `user` message, exactly as in any other tool loop. The open server-side call doesn't prevent a directly called custom tool from going async, so a first result in that message can be a running result. A wait call, with which Claude asks the application to wait for a running result, must be answered without holding it.

With any other value, of which `max_tokens` is one example, the response doesn't go back at all. The application builds the next request's `messages` without it.

These three rules apply to responses that have a server-side block with no result, so the identifier test comes before the branch on `stop_reason`.